`disable_parallel_tool_use` turns off parallel tool use in the Claude API, the default behavior in which Claude may call multiple tools in a single response. Set it to `true` inside the `tool_choice` object; it is not a top-level request parameter.

```json
{
  "tool_choice": {"type": "auto", "disable_parallel_tool_use": true}
}
```

What the setting does depends on the `type` of `tool_choice` that accompanies it.